**Acting on things nobody asked about**

A production incident, an incoming email or a repository push happens without any user or model making a request, yet agents increasingly have to act on them. The ask-and-answer design of the Model Context Protocol (MCP) left clients with two ways to notice server-side changes: poll, or keep a connection open. Servers lacked a standard means of describing what is watchable, which parameters apply and what gets delivered. The Events extension, defined in SEP-3415 (created 2026-10-05) for protocol revision `2026-07-28` and later, addresses this problem.